A `/crew dismiss` comment in the pull request review crew (`pr-review-crew`, anthropics/claude-quickstarts) is honored under fixed rules. The command has to begin the comment's first line, and a comment that was edited does not count. It reaches only a finding that was filed before the comment was written. If a later comment dismisses the same finding, it replaces the earlier one. Once a name such as B2 has been dismissed, the crew never assigns that name to a new finding.